When an enforcement action is applied to one of an organization's user profiles on Claude Platform, the organization may want an event about it delivered to its own system. It can arrange this by registering a webhook endpoint for events about those enforcement actions. The feature that handles this registration is called organization webhooks.